**Q: In what order do members come back when I list personal preferences through the Claude Compliance API, and how many can I fetch at once?**

The beta endpoint `GET /v1/compliance/organizations/{org_uuid}/user_preferences`, available to Enterprise organizations, sorts members by when they joined the organization, with the oldest first. Two query parameters control pagination. `limit` sets the maximum number of results per request: it defaults to 20 and accepts values from 1 to 100. `page` selects the next batch, using the token from the previous response's `next_page` field. Because `limit` is only a maximum, a page can be shorter or even empty while more results remain, so continue until `next_page` is `null`.